**Q: What was the thinking behind keeping MCP proposals as files in the repo? Did they borrow that from somewhere?**

A: They did. SEP-1850, the Model Context Protocol process proposal created 2025-11-20, mirrors processes used by Python Enhancement Proposals (PEPs) and other standards bodies. Storing each SEP (an MCP proposal) as a markdown file in `seps/` keeps authoritative specs versioned with the code.

Five benefits are given: built-in version control through Git, standard code review workflows, a clear history of every change, support for multiple contributors working together, and natural integration with the specification repository. The earlier GitHub Issues process was weaker on version control and made long-form collaboration harder. SEP-1850 is Final and preserved as a historical record, reflecting the design as accepted rather than later changes.